**I deactivated a user in our identity provider a moment ago. Their Claude sign-ins are gone instantly, aren't they?**

Not instantly. A member removed from a Claude organization normally has their sign-ins end within a few minutes, including Claude Code sign-ins on remote machines from Claude Desktop SSH sessions. When your identity provider manages membership through SCIM, those few minutes begin only once the provider has sent the change, which may not be the moment you clicked.

Verify the result: open **Organization settings > Members** at claude.ai and check that the member is gone. If their email address was changed in the identity provider at some earlier point, search for the earlier address as well as the current one.